**Bug review: the sign-up that ended too early and the one that ended too late**

A calendar product lets new users sign up while adding its connector in Claude. The feature relies on signing in with Claude, a beta service whose endpoints and behavior can change. Two requests are involved: Claude's authorization request to the product's authorization server, which the server saves, and the product's own sign-in request to `auth.claude.com`, which asks who the person is. The team reviewed two bugs.

**Bug 1: a denied sign-in closed the whole flow.** When `auth.claude.com` returned `access_denied`, the server discarded Claude's request and passed the error straight on to Claude. The person never saw the product's other login options.

*Fix:* the server now keeps Claude's request and shows the login page with a way to cancel. The error goes to Claude only if the person cancels there. After the change, two paths send `error=access_denied` to Claude's `redirect_uri` with Claude's `state`: cancelling on that login page, and declining on the permission screen, which is the page where a person allows an OAuth client to access their account.

**Bug 2: stale redirects.** A person left the permission screen open over lunch and then clicked the allow button. The server redirected with an authorization code, but it had saved Claude's request more than 30 minutes earlier, and Claude refuses a redirect at that point.

*Fix:* the server compares the saved time with the current time before it redirects to Claude. Past 30 minutes it sends no redirect and displays a message asking the person to connect again from Claude.